Marta runs a small ceramics shop online and takes most of her payments through PayPal. She already uses Claude for writing product copy, and she wonders whether the same assistant could also work with her payments account instead of her switching between windows.

The Claude marketplace has a listing for this. It is called PayPal and carries the tagline "Access PayPal payments platform." The connector is a PayPal MCP server, and its listing says it enables AI agents to interact with the PayPal platform. That is the link Marta is looking for between an AI assistant and her payments provider. The listing page offers an "Add to Claude" button, which opens in a new tab, and that button is how she adds the PayPal connector to Claude.